**Registering hooks in .claude/settings.json**

`.claude/settings.json` is a settings file in which Claude Code hooks can be registered, and committing it shares those hooks with the team. This configuration adds a guardrail on PreToolUse, the event that fires before a tool call, for the Bash tool:

```json
{
  "hooks": {
    "PreToolUse": [
      {
        "matcher": "Bash",
        "hooks": [
          {
            "type": "command",
            "command": "${CLAUDE_PROJECT_DIR}/.claude/hooks/redact-secrets.sh",
            "args": []
          }
        ]
      }
    ]
  }
}
```

The script, `.claude/hooks/redact-secrets.sh`, must be made executable with `chmod +x`.